**`--google-cloud-workspace-id` names the workspace for `ant`**

`--google-cloud-workspace-id` tells the `ant` CLI (1.43.0 or later) which Anthropic workspace to use on Claude Models on Google Cloud (Anthropic managed). Its environment equivalent is `ANTHROPIC_GOOGLE_CLOUD_WORKSPACE_ID`. The shorter names are a trap: `--workspace-id` and `ANTHROPIC_WORKSPACE_ID` make `ant` send a header that this platform refuses.

```bash
unset ANTHROPIC_WORKSPACE_ID
export ANTHROPIC_GOOGLE_CLOUD_WORKSPACE_ID=wrkspc_...
```

Leave `--workspace-id` off every command aimed at this platform.